**Q: My friend on Max has a Claude side panel in Chrome that saves sessions to Cowork. Mine at work, on Enterprise, looks different. Why?**

You are probably seeing the classic side panel. On Enterprise plans, the Claude in Chrome side panel runs as a Claude Cowork session only after an owner or admin enables two things for the organization: Claude in Chrome and Cowork in the cloud. Until both are on, Enterprise users get the classic experience, so contact your admin.

Your friend's version follows from the plan. Max, Ultra, and Team plans run the side panel as a Cowork session, and Pro plans get it as the rollout reaches each user.